**I'm only reworking a plugin skill that already exists, so plugin-dev's example-gathering step is pointless for me, right?**

No. Step 1 of the Skill Creation Process in plugin-dev's skill-development skill, which guides skill building for Claude Code plugins, remains valuable even when working with an existing skill. The condition for skipping it is different: the skill's usage patterns must already be clearly understood.

The aim of the step is to understand concrete examples of how the skill will be used. Those examples can come directly from the user, or they can be generated and then validated with user feedback. Step 1 concludes once there is a clear sense of the functionality the skill should support.